A team that calls Claude through Claude Platform on AWS has the same server-side trace coverage as a team on the Claude API or on Claude Models on Google Cloud (Anthropic managed). On each of the three platforms, Messages API requests and Managed Agents sessions can be traced, whichever model they use. The feature that provides this coverage is OpenTelemetry API tracing, listed as Available for both APIs. It delivers spans to your observability platform with no change to your code.